`rewindFiles()` in the TypeScript Claude Agent SDK (`@anthropic-ai/claude-agent-sdk`) is called on the object that `query()` returns. The checkpoint it needs is captured during the original run when `message.type === "user" && message.uuid`. For a later rewind, a new query reuses `opts`, which enable checkpointing and `replay-user-messages`, and adds `resume`:

```typescript
// In the original run's loop
if (message.type === "user" && message.uuid && !checkpointId) {
  checkpointId = message.uuid;
}

// Later
const rewindQuery = query({
  prompt: "",
  options: { ...opts, resume: sessionId }
});

for await (const msg of rewindQuery) {
  await rewindQuery.rewindFiles(checkpointId);
  break;
}
```